**Lecture notes: the jobs a terminal API client does, and how `ant` handles them**

Calling an HTTP API from a shell involves several separate chores: picking the endpoint, composing the request body, getting file contents into that body, reading the result, and collecting long lists. Anthropic's CLI for the Claude API, `ant`, has a built-in answer to each one.

*Picking the endpoint.* Every Claude API resource is exposed as a subcommand of `ant`. The Messages API, for instance, is reached through `ant messages create`.

*Composing the body.* With `curl`, the developer writes the JSON by hand. `ant` builds the body itself, either from typed flags on the command line or from YAML sent on standard input (stdin). Input can come from YAML or JSON files as well.

*Including a file.* When a string field of the request should carry text that already lives on disk, an `@path` reference makes `ant` inline the contents of that file into the field.

*Reading the result.* The CLI formats output and filters responses. A query given to the built-in `--transform` option extracts the fields of interest from the response, work that would otherwise go to a second program such as `jq`.

*Collecting lists.* List endpoints deliver their results in pages. `ant` paginates those endpoints automatically, which is another point in its favor when compared with `curl`.

**Review question.** A script needs to send a long prompt stored in a text file and keep one field of the reply. Which two `ant` features apply? The `@path` reference supplies the file's text to the string field, and `--transform` selects the field from the response.